**What does 403 `user_profile_billing_not_authorized` mean? Oddly, a similar failing request gave me `user_profile_not_billable` instead.**

In Claude API linked billing (beta), `user_profile_billing_not_authorized` means that no connection lets your request bill the user profile it names. A connection is the record linking a customer's Claude organization to one of your profiles. The response doesn't give the reason.

The two codes can overlap. When a request fits causes of both, the API can return either one. An example is a request sent with the wrong credential for a customer who also isn't linked. Handle both codes together in your code and in debugging: if the causes of one don't explain the refusal, go through the causes of the other.